**ARNs, EC2 schemas and S3 bucket names as prompt test cases**

A regex pattern for S3 bucket names, a JSON schema for an EC2 configuration, and code that pulls an account ID out of an ARN are all realistic things to request from a prompt that writes AWS code. Tasks of this kind are what Claude produced when asked for three AWS-related test cases in Claude Academy's "Claude with Amazon Bedrock" course. Together they form the course's generated evaluation dataset, the inputs used to test its example prompt.